**Which step slowed down the build agent?**

A game studio runs a Claude Managed Agents agent that compiles levels inside a self-hosted sandbox, meaning the studio's own environment executes the tools. An engineer searches the Claude API's spans for tool timings and finds none for those tools.

Because the sandbox runs the tools, their OpenTelemetry spans are produced by the Anthropic SDK rather than by the API. The environment worker in the Python, TypeScript, and Go SDKs emits one span per tool it runs and one per request it sends. All of them are collected under a single `anthropic.environment.work` span for each work item, so that span is where the engineer should start reading.

The two sides still connect: when the worker sends a tool result, the API span for that request appears nested beneath the matching SDK span.